**Q: When I list where a federation rule is enabled, do I get workspace names back or only IDs?**

Both appear. In the example 200 response of the Claude API's List Federation Rule Workspaces endpoint (`GET /v1/organizations/federation_rules/{federation_rule_id}/workspaces`), an item in `data` looks like this:

```json
{
  "created_at": "2024-10-30T23:58:27.427722Z",
  "created_by_actor_id": "created_by_actor_id",
  "federation_rule_id": "federation_rule_id",
  "type": "federation_rule_workspace",
  "workspace_id": "workspace_id",
  "workspace_name": "workspace_name"
}
```

Alongside `workspace_id` and `workspace_name`, the item carries a `created_at` timestamp, `created_by_actor_id`, `federation_rule_id`, and a `type` of `"federation_rule_workspace"`. The ID and name values shown are placeholders. Only explicit per-workspace enablements are listed, and the call requires an `org:admin` OAuth access token instead of an Admin API key.